**Q: Our MCP client is a phone app, and it loses signal all the time. If it drops in the middle of a long operation, does the user have to start the whole thing over?**

Not if the server ran the operation as an MCP task. In MCP Tasks, the Model Context Protocol extension for long-running operations, the task ID is a durable handle that survives disconnects. When your app disconnects, or even crashes and restarts, it can resume polling with `tasks/get` using the same ID it was given originally. This crash resilience is the reason Tasks fit mobile clients, intermittent networks and any other environment where connections tend to drop.